**Plan in XML, then execute**

Before any content is generated, one LLM reads the task and context, weighs which approaches are worth pursuing, and outputs an XML list of structured subtask descriptions. Only after that do other LLMs perform the described work. The first step is called the analysis and planning phase and the second the execution phase, and together they form the orchestrator-workers pattern taught in the Claude Cookbook, with the planner as orchestrator and the performers as workers.